A team building a contract-drafting tool wants each law firm to pay for its own Claude usage. The lead developer wonders whose identity the server should use, since tying nightly jobs to an engineer's personal login seems fragile.

Linked billing, part of the Claude Platform OAuth beta on the Claude API, lets customers pay for a product's Claude usage through their own Claude organization. In this setup the back end calls the Claude API as a service account, a non-human account inside the vendor's Claude organization.

The team registers its product as an OAuth app in the Claude Console and picks one service account as the app's operator. That operator service account is the only account able to bill linked customers, so the billed traffic must come from it. Setting this up requires the Admin role.